**Q: We have 150 test prompts for our Claude app and want sign-off before any grading. Would a page with a random 20, trimmed to the first line, be enough?**

No. What you're describing is an inputs review page, and it shows every input in the eval set, each one in full, together with its id and its tags. Sampling and trimming both fall short of that. Long inputs can start collapsed, provided the complete text is on the page.

Print two more things on it: the question the reviewer is answering (for instance, "Do these cases reflect what real users ask?") and how to respond, which is in chat, referring to cases by their case id. The page itself is a static, self-contained `.html` file in the flow directory.